A safety-check `session.error` event, one that ends the turn because of a check by Anthropic, also ends the thread's scripts in a Claude Managed Agents (beta) session with async tools. The server closes the scripts' calls as well, even calls that wait on you, and an answer for a closed call has no effect on it. This error isn't a stop. After most stops the scripts would stay open and continue with no time limit.